**`user.define_outcome` in the launch-your-agent starting build**

`user.define_outcome` is the event that kicks off a run in the default build of launch-your-agent, Anthropic's Claude Code skill for building on Claude Managed Agents. The event defines an Outcome, which is the task together with a rubric for grading it and a bound on iterations. By default the rubric is text and the bound is `max_iterations: 3`. The agent writes its results to `/mnt/session/outputs/`, and they are fetched from there through the Files API.